A fitness-coaching backend has separate handlers for the result of creating an instruction bundle and the result of fetching one, annotated with `CreateSkillResponse` and `GetSkillResponse`. The developer is moving off a beta and needs to know which types to expect.

The bundles are Agent Skills, folders of instructions, scripts and resources managed through the Skills API on the Claude API. Under the `skills-2025-10-02` header, there was one response type for each operation, which is where those two names come from.

Without the header, the Skills API uses four response types: `Skill`, `SkillVersion`, `DeletedSkill` and `DeletedSkillVersion`. They replace the per-operation types. When the backend drops the header, its annotations should move to these four names. Requests that still send `skills-2025-10-02` continue to return the beta response shapes.